`~~category` is the placeholder pattern used in the files of the finance plugin in Anthropic's knowledge-work-plugins GitHub repository. It consists of two tildes followed by the name of a tool category, and it stands for whatever tool the user connects in that category. The plugin's CONNECTORS.md illustrates the pattern with `~~data warehouse`, which might mean Snowflake, BigQuery, or any other warehouse that has an MCP server. The placeholder itself therefore does not fix a product; the user's connection determines which tool it refers to.